A chief of staff hears from sales and product managers that the lawyers block every new tool, and he wonders whether getting the lawyers to try AI themselves would change that. Mark Pike, Associate General Counsel at Anthropic, argues that it does. In Anthropic's December 2025 article on its legal team, he said the goal in adopting Claude "was to turn the legal team from 'the department of no' into cross-functional thought partners." His reasoning concerns the rest of the company: "When legal teams get excited about AI, we stop being the blocker for wider adoption. Other teams see what we're doing and they realize they can do it too." The claim is Pike's own account of his team's experience at Anthropic.